**New to agent loops. I want Claude to see how long it has been running. What do I append, and to what?**

Append the elapsed time in whole seconds, written like `[elapsed 252s]`, to the end of the newest `user` message. Do it before every request, the first one included. Placement depends on what the message holds. On the first request, the clock is a text block of its own that follows the task. When the message carries tool results, the clock goes inside the last tool result's text, at its end, after a blank line:

```
<text of the last tool result>

[elapsed 252s]
```

Anthropic used this format in its Claude Opus 5.5 measurements on the Claude API, alongside a sentence telling the agent that time matters.